There is one case in which a Claude Managed Agents client sees a call to its custom tool and stays silent. The server supplies the answer to that call, so the client has no result to send, and it must not execute the tool either. An event loop simply moves on to the next event. You recognize the case by the permission field of the `agent.custom_tool_use` event, which can hold `allow`, `ask` or `deny`: the silent case is `evaluated_permission: "deny"`.